# Design note: delivery semantics of Claude Code channel notifications

**Scope.** This note covers what a channel server can assume after it emits an event. A channel is an MCP server that pushes events into a Claude Code session. It does so with the `notifications/claude/channel` notification, whose params are a `content` string (the event body) and an optional `meta` map of type `Record<string, string>`. Channels are in research preview, with explicit enablement needed in Team and Enterprise organizations.

**Sending is fire-and-forget.** No acknowledgement comes back from Claude Code. When the server awaits `mcp.notification()` on its `Server` instance, the promise resolves at the moment the message is written to the transport. Marking an event as processed at that point would be wrong, because Claude may not have seen it yet.

**Some losses are invisible.** If the session did not load the server as a channel, or organization policy blocks it, Claude Code throws the events away and the server gets no error. The absence of an error therefore does not show that an event was delivered.

**Order is preserved, and events may be batched.** Events queue into the session and are processed in sequence. Consider three CI alerts that land while Claude is busy with a task: all three are delivered together on the next turn, and Claude handles them as a group. The server should not count on one turn per event.

**Concurrency comes from sessions.** A single session works through its queue in order. If two event streams are independent and need processing at the same time, such as monitoring alerts and an unrelated chat bridge, run separate Claude Code sessions.